Everyone maintaining the volunteer-shift planner for a city food bank knows Node, and nobody wants to own a pipeline step built from command-line tools. They still need GitHub's signed token before their job can ask Claude to draft the weekly schedule email.

The `actions/github-script` action fetches the same OpenID Connect (OIDC) identity token as a curl call, in JavaScript. Its `core.getIDToken(audience)` function returns the JSON Web Token (JWT), and `fs.writeFileSync` saves it:

```yaml
- name: Fetch GitHub OIDC token
  uses: actions/github-script@v8
  with:
    script: |
      const fs = require('fs');
      const token = await core.getIDToken('https://api.anthropic.com');
      fs.writeFileSync('/tmp/gha-jwt', token);
```

The workflow or job still needs the `id-token: write` permission. Workload Identity Federation (WIF) on Claude Platform then exchanges the saved JWT for a short-lived Anthropic access token, which the GitHub Actions job uses to call the Claude API.